Trigger eval queries are test prompts that check whether a skill's description causes Claude to invoke the skill. In the skill-creator skill from Anthropic's claude-plugins-official GitHub repository, writing them is Step 1 of description optimization. Claude creates 20 queries: 8-10 that should trigger the skill and 8-10 that should not. They are saved as a JSON array in which every object has a `query` string and a `should_trigger` boolean:

```json
[
  {"query": "the user prompt", "should_trigger": true},
  {"query": "another prompt", "should_trigger": false}
]
```